**Questions about prompt caching and cost work on the Claude API**

*Our app has no quality eval. Where do we start cutting cost?*
Start with caching. The no-eval checklist then continues through input trim, agent-loop hygiene, output, batch and effort, and it finishes with the model.

*We do have an eval. Is caching one of the levers to search over?*
No. In an eval-driven search, caching counts as configuration that has to be healthy for cost measurements to be accurate. A cache mostly fails through silent invalidation, which means a distorted cost number can arrive with no obvious sign of the cause.

*What practices keep the cache trustworthy?*
There are three. Check its health again after every change, beyond the initial setup. Know what the usage fields show when the cache loop is working. If reads decline, hunt for the particular invalidator responsible.

*Can an effort change be that invalidator?*
Yes. On the Messages API, top-level effort helps determine the rendered prompt, and altering it during a conversation can invalidate the cache fully or partly.

*Has that been measured?*
One probe made directly against the API, using a top-tier model, compared the two cases. All 3 top-level effort switches caused the whole prefix to be re-billed. Across 9 continuations that kept the same effort, re-billing never occurred. The probe is a small sample, so run a comparable one on the model that your app uses and watch `cache_read_input_tokens` in the responses.